**Questions and answers: how Coinbase engineered its Claude deployment**

These answers follow Anthropic's case study of Coinbase, the cryptocurrency exchange, which refers to Claude without naming a model version.

*What does Claude do inside Coinbase's customer support chatbot?*
The chatbot is an agentic system in which Claude handles three jobs: rephrasing the query, generating the response, and styling the output. Robust financial compliance guardrails are part of the system. The case study says automation increased, with more inquiries resolved without a human stepping in.

*Did Anthropic help with the prompts?*
Yes. Several collaborative sessions took place before Coinbase released its conversational AI system. Coinbase presented its system architecture and the prompts in its AI chain, and it then incorporated the feedback, best practices, and prompt optimization tips that Anthropic offered. Examples of Anthropic's own complex internal prompts inspired Coinbase to give its instructions to Claude a more effective structure.

*Why does Coinbase use Claude across more than one cloud?*
According to the case study, the multi-cloud strategy ensures high availability and effective load balancing, while redundancy enhances security. Managing AI model quotas across different cloud platforms optimizes both performance and cost. Varsha Mahadevan, Senior Engineering Manager at Coinbase, said of Anthropic's multi-cloud solution, "It exceeded our performance benchmarks and met all our security requirements, making it the ideal solution."

*Does the deployment do anything for staff who are new to the job?*
Mahadevan said that new support agents arrive every week and that the Agent Assist chatbot, Coinbase's tool for human agents, makes their onboarding smoother. It lets them query knowledge bases, offers multi-lingual support, and efficiently processes a wide range of unstructured text inputs.